**Final result: a first `tool_result` without `status`**

A final result ends a tool call in the Claude API, and the call takes no late results (further outputs for the same `tool_use_id`) after it. A call's first `tool_result` counts as final whenever it lacks `status`. The wording of `content` has no effect, so this block closes `toolu_01` despite its text:

```json
{
  "type": "tool_result",
  "tool_use_id": "toolu_01",
  "content": "Started job 12. The tests are still running."
}
```

Adding `"status": "running"` makes a custom tool call async instead.